**Where does the Anthropic CLI remember which permissions my login asked for? Do I repeat them every time?**

The `ant` CLI keeps them on the profile, the named set of login settings it stores. These permissions are OAuth scopes. You request them at login with the `--scope` flag of `ant auth login`, and the scope set then persists on that profile.

You can also edit the stored value, since `scope` is a config key accepted by `ant profile set`. That edit follows the same rule as the other config keys: credentials that were already issued stay as they are. The new scope set takes effect only once you log in again under that profile:

```sh
ant auth login --profile <name>
```